# Design note: caching layout for a research agent

The agent calls the Claude Messages API with several tools, fixed instructions, a RAG (retrieved document) context that changes daily, and a growing conversation. Prompt caching is available on all active Claude models, either through a top-level `"cache_control": {"type": "ephemeral"}` field (automatic caching, the easiest option) or through explicit breakpoints on individual blocks. We chose explicit breakpoints.

**Layout.** Four is the maximum number of breakpoints per prompt, and we use all of them:

1. the last tool definition
2. the static instructions
3. the RAG documents
4. the final user message

One breakpoint is usually enough. Ours are justified because the sections update at different frequencies. The four-part pattern is a good match for multi-tool agent systems, RAG over large documents, long conversations that must retain context, and prompts whose parts are optimized independently, and this agent has all of those traits.

**Settings held steady.** Tool use and vision are compatible with caching, yet altering tool use settings breaks the cache, as does a change in whether the prompt includes images. Thinking configuration is rendered into the prompt, so a mode switch or a new extended-mode budget invalidates cached message prefixes and may invalidate the system prompt and tool caches as well. Changing `output_config.effort` carries the same risk. The agent therefore keeps these values fixed during a conversation.

**Lifetime.** The cache lifetime runs from the beginning of the request that writes or reads an entry, and time spent generating uses it up. The agent writes long reports, so its next request may begin after the default 5 minutes have passed. We selected the 1-hour TTL for that reason.